`teardown.py` is the cleanup script of the Sentry triage Managed Agents quickstart (`managed-agents/sentry` in anthropics/claude-quickstarts). For a disposable evaluation, it removes everything:

```
uv run python teardown.py
```

Because the quickstart is a cron-scheduled deployment, its CLAUDE.md also instructs Claude not to leave the schedule active without asking the user.